A backend developer at a translation service asked for one-hour Claude API tokens for his batch worker, yet the tokens run out after about twenty minutes.

The worker gets its tokens through a federation rule, exchanging an assertion from its external OIDC issuer for an OAuth access token. The `token_lifetime_seconds` body parameter of the Claude API's beta Update Federation Rule endpoint (which needs an `org:admin` OAuth token) replaces the lifetime of the tokens that the rule mints. It accepts 60 to 86400 seconds:

```json
{"token_lifetime_seconds": 3600}
```

Minted tokens are capped at `max(60, min(this value, 2 × remaining assertion validity))` seconds. His assertion had 600 seconds left at exchange, so the cap was 1200 seconds, not 3600. With only 20 seconds remaining, the formula would give 60. Raising the parameter changes nothing here; reaching the full hour takes an assertion with at least 1800 seconds of validity left.